# Exercise set: write the model ID for each deployment

Claude Fable 5.2 and Claude Mythos 5.2 have the same capabilities, but who may call each one, and under which identifier, depends on the organization and the platform. Work out each case before reading the answer.

**Case 1.** A two-person startup has a Claude API account and no special status. Which of the two models can it call?

*Answer:* Claude Fable 5.2, as `claude-fable-5-2`, which is open to all Claude API customers. `claude-mythos-5-2` is limited to organizations verified through Anthropic's verification programs, such as the Cyber Verification Program. To get it, the startup would apply to the program that covers its use case or contact its account team.

**Case 2.** A company on AWS wants Claude Fable 5.2. What are its routes?

*Answer:* It has two. Claude Platform on AWS takes `claude-fable-5-2`. Amazon Bedrock serves the model on the `bedrock-runtime` endpoint only and needs an inference profile ID, such as `global.anthropic.claude-fable-5-2`.

**Case 3.** A verified organization wants Claude Mythos 5.2 on Amazon Bedrock.

*Answer:* It calls `bedrock-runtime`, the only Bedrock endpoint with this model, using an inference profile ID such as `global.anthropic.claude-mythos-5-2`.

**Case 4.** A team can't remember whether its Claude Models on Google Cloud offering is Anthropic managed or Google managed. Does the ID change?

*Answer:* No. Both offerings use `claude-fable-5-2`, and verified organizations use `claude-mythos-5-2` on either.

**Case 5.** The same team adds Claude in Microsoft Foundry.

*Answer:* The IDs are again `claude-fable-5-2` and, for verified organizations only, `claude-mythos-5-2`. In Foundry, both models run on Anthropic infrastructure.